Before looking up how to manage members, spending, or data for Claude, a new administrator should ask one question: is this organization for writing software against the Claude API, or for people working in apps like claude.ai? The answer decides which admin features are relevant. If the purpose is building with the API, the organization is a Claude Console organization. If the purpose is using the apps, it is a Claude Enterprise organization.